**I went to platform.claude.com to log in to the org we made through Google Cloud and got nowhere. How am I meant to get in?**

Enter from the Google side. With Claude Models on Google Cloud (Anthropic managed), email sign-in to the Anthropic organization isn't available. Go to the Claude page in the Google Cloud console, where an **Open Claude Console** button appears once the organization is active. Clicking it makes Google Cloud check your IAM access and then redirect your browser to `platform.claude.com`, where you arrive signed in. Among the predefined roles, only `roles/claude.admin` on the project lets you through.

Google may ask you to allow the Claude Console, or show "Access blocked". In that case, ask your Google Workspace or Cloud Identity administrator to allow the Claude Console.